# How to prepare packages and files for clinical-trial-forecast

These steps get a computer ready for the clinical-trial-forecast skill, which Anthropic publishes in its anthropics/life-sciences repository. The skill runs in Claude Science on Linux (macOS is untested and Windows is not supported) and forecasts whether a registered trial will meet its goal.

**1. Provide the required Python packages yourself.** The skill installs nothing. Its own scripts rely only on the Python 3 standard library, but the model step, which builds a Monte Carlo simulation, needs numpy, scipy and pandas.

**2. Choose among the optional packages.** The skill's `requirements.txt` covers three:

- matplotlib produces figures.
- markdown produces the HTML report.
- pyarrow allows Parquet input to `scripts/add_data.py`.

**3. Make the run folder.** Use a new one for each trial.

```
mkdir -p ~/trial-forecast/uploads/records ~/trial-forecast/uploads/docs ~/trial-forecast/outputs
```

**4. Copy in files from sources you trust.** ClinicalTrials.gov records go in `uploads/records/` and documents go in `uploads/docs/`. The README warns that text in these files can steer the agents, which is why it asks for trusted sources.

**5. Look at the top level of `uploads/`.** If a file named `project.json` sits there, it takes the place of the run's setup step. The README lists this behavior under the same warning about files steering the agents.

**6. Check the claims afterward.** Once the report arrives, compare its claims with their sources, as the README advises. The report, `forecast_report.md`, has numbered sources, and `forecast_claim_ledger.md` records each headline claim with its checker's verdict.